Kwame has one afternoon to revise a skill that lost a head-to-head test. He could change a dozen things and wants to know which edits deserve his time first.

The Post-hoc Analyzer agent in the skill-creator plugin produces that list in Step 7. Its suggestions are aimed at the losing skill and rest on the earlier analysis of both skills and both transcripts. They cover four kinds of change: specific instruction changes to make, tools or scripts to add or modify, examples to include, and edge cases to address. The agent's direction on ordering is "Prioritize by impact. Focus on changes that would have changed the outcome." Kwame can therefore start with the edits that bear on the win or loss and leave the smaller ones for later.